Rewinding a Claude Code session, resuming it later, or forking it into a new one all depend on the conversation having been recorded. Claude Code keeps that record locally while work is under way, logging each message, each tool use, and each result in plaintext JSONL format. The files sit under `~/.claude/projects/`. Files edited by Claude are snapshotted as well.